**Signing in to Claude and landing on the settings page**

A member of a Claude Enterprise organization might sign in and arrive at their settings page with no product to open. For someone whose role is "Custom," access comes entirely from the roles assigned to their groups. This sign-in result is what appears when no product access at all is granted by the member's custom roles.